Kwame kicked off a step on a large .NET codebase that started many agents at once. He would like to know how many are still working, how many have finished, and what they are busy with.

The fleet view answers this. It is part of the live pane in the code-modernization plugin for Claude Code, an early-access feature turned on with `CLAUDE_CODE_ENABLE_FUNCTION_HOOKS=1`. The view counts every agent loop that makes a tool call. That count includes a workflow's agents, which the engine does not list by name.

From the count, the pane shows how many agents are active and how many are done, along with what the most recent ones are doing. Kwame can also watch the pane's map, where a module's tile lights up for a few seconds when an agent reads it (blue) or writes to it (yellow).